`claude plugin list --json --available` changes the shape of Claude Code's output from an array to a single object. Its `installed` field holds the array of installed-plugin objects. Its `available` field holds one object per marketplace plugin that isn't installed, or is installed only for other projects. Each has `pluginId` (`name@marketplace`), `name`, `marketplaceName`, and `source`, which is a string for a relative path and an object otherwise. `description`, `version`, and `installCount` are included when known.

```bash
claude plugin list --json --available
```